**If I set `ANTHROPIC_BEDROCK_REGION_PREFIX`, will Claude Code change the inference profile IDs and ARNs I've already configured?**

No. Claude Code leaves Amazon Bedrock inference profile IDs and ARNs that you configure yourself as written, and it doesn't rewrite `modelOverrides` values either. `modelOverrides` is the setting that maps a model version to its own application inference profile ARN:

```json
{
  "modelOverrides": {
    "claude-opus-4-7": "arn:aws:bedrock:us-east-2:123456789012:application-inference-profile/opus-47-prod"
  }
}
```

That ARN isn't rewritten, and neither is an ID such as `us.anthropic.claude-opus-5-5` that you set yourself. Anthropic-format model IDs are handled differently: they resolve through the same mapping that the `/model` picker uses.